Sixty seconds is one workable bound on how long a self-hosted sandbox worker in Claude Managed Agents (beta) waits for a wrapped MCP tool, that is, an MCP server tool served as a custom tool. With a bound configured on the MCP client, failures arrive faster and are clearer, because a call that hangs ends as an error result and does not stall. In Python, where `read` and `write` come from the MCP transport, the setting is the `read_timeout_seconds` argument of `ClientSession`:

```python
from datetime import timedelta
from mcp import ClientSession

ClientSession(read, write, read_timeout_seconds=timedelta(seconds=60))
```